**Q: I'm new to this. My app uses Claude on Google Cloud's Vertex AI, and I need it to work with live information and actually do things, not only chat. What's the mechanism for that?**

You want tool functions. A tool function is a Python function that Claude can call when it needs additional data to help the user. Tool functions cover both needs you describe: giving Claude access to real-time information, and giving it the ability to perform actions. A function that returns the current date and time is an example of the first kind, and a function that sets a reminder is an example of the second. You write the function in ordinary Python, then describe it to Claude with a JSON schema and integrate it into your chat system.